Blocking a file marked Confidential from being uploaded to Claude is an enforcement task, and the Compliance API's label data serves another purpose. That API tells a Claude Enterprise reviewer which Microsoft Purview sensitivity labels a file carried at upload, through file metadata, chat messages, and the Activity Feed, with label reporting in beta. When the goal is to permit or refuse an upload according to its label, the feature to use is label checks in Inference hooks.